**Canto's reported EBITDA gain**

Canto had already added 5 points of cash EBITDA (earnings before interest, taxes, depreciation, and amortization) in 2026, while still midstream in its move to an agentic operating model with Claude, according to CEO Wain Kellum. In Anthropic's "Voice of the CEO" interview, he said he expected the digital asset management company to add meaningfully more the following year while continuing to grow the top line. On how he knew the effort was working, Kellum said it "shows up in the work first, then in the numbers."